**Q: We negotiated discounted rates, yet the dollar amounts our developers see in Claude Code don't match the invoice. Shouldn't it pull our prices from the Claude Console?**

Claude Code doesn't read rates from the Claude Console or from your contract. You supply them yourself with the `modelPricing` setting, which requires v2.1.242 or later and is deployed through managed settings.

`modelPricing` makes Claude Code report spend at the rates your organization pays instead of list price, so that the figures developers see match your bill. The key is unset by default. In that state Claude Code reports list price, unless a host application that embeds Claude Code supplies a pricing table of its own.